A text adventure game inserts a fresh instruction whenever the player enters a new room: a `system` or `developer` message placed in the middle of the chat history. OpenAI's API permits that placement. After the developer routes the OpenAI SDK to Claude, all the room instructions reach the model together at the start.

The cause is hoisting in the OpenAI SDK compatibility layer, which lets OpenAI SDK code call the Claude API. The layer collects every system and developer message, wherever it sits, joins them with one newline (`\n`) between each, and sends the result as the top-level `system` field, before all messages. For both roles, `content` is fully supported but moved, and `name` is ignored.

Instructions that must arrive partway through the story call for mid-conversation system messages in the native Claude API.